A one-line report that starts with `Reloaded:` and counts plugins, skills, agents, hooks, plugin MCP servers, and plugin LSP servers is what Claude Code prints after reloading all active plugins. The count of plugin MCP servers is left out when the session lacks an interactive terminal. If the report also says `N errors during load. Run /plugin for details.`, at least one plugin failed. The command behind this output is `/reload-plugins`.